**Q: If Git can't use a folder's `.git` on my WSL host, Claude Desktop just starts the Code session without a worktree, correct?**

That was the old behavior. Claude Desktop v5.1231.0 (2026-11-10) changed worktree sessions in Code on SSH and WSL hosts. Before that release, a session on a folder whose `.git` Git can't use would start without a worktree. The release made the app refuse such a folder in most cases, and the card says why. So if a worktree session on an SSH or WSL host is refused, read the card for the reason. The refusal applies in most cases, not in every case.